**Why breaking changes come first in Anthropic Terraform provider reviews**

Terraform users often run configurations and state written months earlier, with nobody watching and the apply gated on `terraform plan -detailed-exitcode`. A provider change that disturbs those old files reaches people who aren't there to catch it. For that reason the anthropics/terraform-provider-anthropic repository puts compatibility ahead of other review concerns. Its REVIEW.md file has a reviewer look for breaking changes in each pull request before turning to anything else.